**A second install doesn't mean a second set of connectors**

Imagine a Claude Enterprise MCP tunnel that already serves two MCP servers, each added in claude.ai. You now deploy a further install of that same tunnel and also bring a third server behind it. How many additions does claude.ai need? Just one, for the third server. The first two are skipped because they are already covered. The underlying rule is that each MCP server needs exactly one custom connector, and another install of an existing tunnel skips servers that have theirs.